To connect Claude with the Qase Test Management Platform, the Claude marketplace offers a plugin that its listing calls a comprehensive integration with that platform. The plugin is named Qase Test Management. Its page is found at claude.com/marketplace/plugins/qase-test-management, where an "Add to Claude" link is provided for adding it to Claude.